**Writing a company newsletter with and without tool access**

The company newsletter guide in the internal-comms skill, part of Anthropic's anthropics/skills repository on GitHub, covers two situations: Claude can reach the company's tools, or it cannot.

| | With access | Without access |
|---|---|---|
| Origin of the material | Slack, email, calendar, documents and external press | What the user says they want to cover |
| What the guide has Claude do | Try to use the tools | Ask the user for the topics |
| Nature of the work | Looking for material, then writing | Mostly polishing and fitting to the newsletter format |

With access, the guide asks Claude to try all five. External press means references to articles or press that the company received over the past week. Documents mean new ones, published in the last week or two, that got a lot of attention. Company-wide vision docs, plans for the upcoming quarter or half, and pieces authored by critical executives are the examples given, and Claude can link them.

Without access, the guide offers two moves. Claude can let the user know directly that responses would be better if access were given. If none of the tools is available, it can also ask the user for the things they want covered, and the job then becomes mostly one of polishing that material and fitting it to the format.

The format includes a style rule. Each bullet is short and to the point, probably about 1-2 sentences at most, and the voice is "we", since Claude writes as part of the company. Many bullets should read along the lines of "we did this" or "we did that".